A recruiting tool has two Claude features: a live chat that calls `/v1/messages`, and an overnight job that scores résumés through the Message Batches API. Tomasz, its product manager, wants customers to pay Anthropic for their own usage and has drafted the banner "All Claude usage is billed to your organization."

Linked billing, a beta feature in which customers link their Claude Console organization to a platform and Anthropic bills them directly, fits only the chat. It covers the `/v1/messages` and `/v1/chat/completions` endpoints, and on each request the platform chooses whether the customer or the platform pays. The Message Batches API and Claude Managed Agents aren't covered yet, so the overnight scoring can't be customer-paid. Tomasz's banner would therefore be wrong. A platform that bills customers for only some features should name them, for example: "Chat is billed to your Claude organization."